**Do I pass the agent ID as a query string when listing agent versions?**

*I tried adding the agent's ID after a question mark, like a filter. Is that how List Agent Versions on the Claude API wants it?*

No. On List Agent Versions, a beta Managed Agents endpoint of the Claude API, the agent ID belongs in the URL path. The endpoint has exactly one path parameter, `agent_id`, a string identifying the agent whose versions you want. Put it between `/v1/agents/` and `/versions`:

```
GET /v1/agents/agent_011CZkYpogX7uDKUyvBTophP/versions
```

The query string serves a different purpose. Its two optional parameters, `limit` and `page`, control pagination.